The MSApps Agents MD Optimizer plugin, according to its Claude marketplace listing, detects anti-patterns in agent-instruction files such as CLAUDE.md and AGENTS.md. The listing names four examples: embedded API docs, negative rules, tutorials, and preemptive file preloads. It introduces them with the word "like", so they are examples rather than a stated complete list. This detection sits alongside the plugin's work of auditing bloated files and rewriting them lean.